Practitioners getting ready for a Claude certification exam can take courses meant for that preparation. The certifications in question are Anthropic's role-based credentials for Claude Partner Network members, whose exams are proctored and identity-verified and lead to a digital badge for those who pass. Certification preparation courses are available in the Anthropic Partner Academy.